An IT director suspects that engineers create artifacts mostly while coding and that other staff create them in conversations. He wants numbers that show where the artifacts come from.

The `product` dimension of Get Artifact Activity, the beta Claude API endpoint `GET /v1/organizations/analytics/artifacts`, identifies the surface that created them. It takes four values: `chat_cowork_unified`, `chat`, `claude_code` and `cowork`. He can break the day out with `group_by[]=product`, or isolate one surface with a filter such as `filter[]=product:claude_code`. One exception applies when filtering: `chat_cowork_unified` is accepted as a `product` value only where Chat and Cowork unified is available. This request, made with a `read:analytics` key, compares the surfaces:

```bash
curl -G https://api.anthropic.com/v1/organizations/analytics/artifacts \
    -H "Authorization: Bearer $ANTHROPIC_API_KEY" \
    -d 'date=2026-09-01' \
    -d 'group_by[]=product'
```